The clinical-trial-protocol skill in Anthropic's anthropics/healthcare GitHub repository splits its workflow into subskills, which are markdown files in the `references/` directory, one for each step. It tells Claude to load them on demand: a step's file is read when that step is ready to execute, not before, and then all instructions inside it are carried out. The skill also sets an error rule. If a step fails, Claude is to ask the user whether to retry or exit, and to save the current state so the workflow can be resumed.